**Adding a third tool to the orchestrator loop. What does my handler have to return to fit in?**

Return an `(output, is_error)` pair, as the two existing handlers do. In Anthropic's Python orchestration mode example for the Claude API, `run_workflow` serves the `Workflow` fan-out tool and `handle_bash_block` serves `bash`. The main loop wraps each pair the same way:

```python
tool_results.append(
    {
        "type": "tool_result",
        "tool_use_id": block.id,
        "content": output,
        "is_error": is_error,
    }
)
```

`block.id` ties the result to the call it answers. Once every call in the response is handled, the whole list goes back as one message: `{"role": "user", "content": tool_results}`. Be aware that the bash handler runs model-written commands directly on your machine with no sandbox, so add sandboxing before going beyond local experiments.